**Node dev here. I thought Claude Code status lines had to be shell scripts with jq. Can I do session cost in JavaScript?**

A Node.js script works too. Node reads stdin asynchronously, so collect chunks in a `'data'` handler and call `JSON.parse` in the `'end'` handler. Optional chaining plus `|| 0` gives a zero fallback for the cost and duration fields, and `toFixed(2)` formats the estimated dollar cost.

```javascript
#!/usr/bin/env node
let input = '';
process.stdin.on('data', chunk => input += chunk);
process.stdin.on('end', () => {
    const data = JSON.parse(input);
    const model = data.model.display_name;
    const cost = data.cost?.total_cost_usd || 0;
    const durationMs = data.cost?.total_duration_ms || 0;

    const durationSec = Math.floor(durationMs / 1000);
    const mins = Math.floor(durationSec / 60);
    const secs = durationSec % 60;

    console.log(`[${model}] 💰 $${cost.toFixed(2)} | ⏱️ ${mins}m ${secs}s`);
});
```